# Review notes: a team's Claude Code effort configuration

A developer proposed these changes for controlling effort, the level that sets how hard the model works in Claude Code:

```text
1. Settings file: effortLevel = max
2. Raise that same setting whenever the review subagent needs more care
3. List "Ultracode" in the team guide as the level above max
4. Use CLAUDE_CODE_EFFORT_LEVEL to get past the organization's limit
```

**Change 1.** The `effortLevel` setting takes `low`, `medium`, `high` or `xhigh`, so pick one of those four. The other configuration route for current and future sessions is the `CLAUDE_CODE_EFFORT_LEVEL` environment variable, which accepts a level name or `auto`. Max stays session-only unless it comes from that variable.

**Change 2.** The settings file affects this session and future ones, which is too broad for one subagent. Put `effort` in the frontmatter of the subagent's markdown file, and it overrides the level only while that subagent runs. Skills support the same field.

```markdown
---
effort: high
---
```

**Change 3.** Please correct the guide, because Ultracode is not an effort level. It is a Claude Code setting that, for substantive tasks, has Claude orchestrate dynamic workflows, fanning work out to multiple agents. It works at whichever effort level the session is running.

**Change 4.** Remove this one. The team is on an Enterprise plan, where an admin can set a maximum effort level per model, and that cap applies to whichever method wins. Developers will not see levels above the cap in the `/effort` picker. Someone who asks for one with `/effort` or `--effort` gets a session at the cap, and Claude Code says so.